**Directly added connectors and domains in Claude Tag**

A directly added connector or domain is one that an admin adds to Slack, a workspace, or a channel without putting it in a bundle (Claude Tag's named set of access). It reaches Claude Tag sessions in that place. A connector whose access is set at **Everywhere**, under **Assign access** on the connector's page, also reaches other cloud sessions. Count both kinds alongside your bundles when you check what Claude Code sessions behind the self-hosted Agent Proxy (public beta) can reach.